**Can we leave the Compliance API off for now and enable it later if we ever need to see who deleted a file from Claude's Files API?**

Enabling it after the fact won't show you the past. The Compliance API's Activity Feed records Files API uploads, content downloads and deletions only while your organization has the Compliance API on. Operations that occur while it is off are not recorded, and you can't recover those records later.

If a file is deleted today with the Compliance API off, no `platform_file_deleted` entry for that deletion will exist, even if you switch it on tomorrow. Turn the Compliance API on before you rely on the Activity Feed as your audit trail for file operations.